**What happens to my in-flight tool work if a user hits interrupt in a Managed Agents session with async tools?**

An interrupt is one case in which the server can close a call while your code is running it. In Claude Managed Agents (beta), closing the call doesn't stop your side. Your code keeps running, and a self-hosted worker can also still run the call. The server ignores whatever result your client sends for it.

Suppose your tool is halfway through uploading a build when the call is closed. The upload carries on, and the result you send afterward is disregarded. To learn that a call has been closed, watch for the error result that the server writes for it.